"What date is 379 days from January 13th, 1973?" A hobby genealogist asks questions like this constantly while dating old family letters, and the volunteer who maintains her society's assistant, built with Claude on Vertex AI, wants answers that she does not need to recount on a calendar.

The reminder project in the Claude Academy course "Claude with Google Cloud's Vertex AI" uses that exact question to motivate its "add duration to date time" tool. This is a custom tool, meaning an ability that the developer builds and Claude calls, and it does the math of adding time periods to dates. Claude does not always handle time-based addition well, especially across many days. The volunteer should therefore stop relying on Claude's own arithmetic and give it a reliable tool of this kind, so that the 379-day question and others like it are calculated accurately.